**Keys confined to their own organization**

An Admin API key with only the `read:connectors` scope gets a 404 if it points `GET /v1/organizations/connector_requests/{directory_connector_id}` at another organization. The same holds for any key except a `read:org_audit` or `read:compliance_org_data` key created for all linked organizations of a parent. Separately, a key lacking an organization of its own has to name one on every call. The query parameter governed by these rules is `organization_id`, on Get Connector Request in the Claude API's Connectors API (beta, Claude Enterprise organizations only).